In Claude Tag, a connector (Claude's link to an outside service) is usable in the channels where it applies. When Claude reaches a service from one channel and fails from a second, the probable explanation is that the connector, or the bundle that contains it, does not cover the second channel. The troubleshooting entry for this situation is titled "A connection works in one channel but not another."